Count the places where `type: object` appears in a plain schema bound for Claude structured outputs, which hold Claude's reply to a JSON schema. Each of those objects, inner ones included, needs the same line. The YAML below has two objects, so the line appears twice:

```yaml
type: object
properties:
  shipping:
    type: object
    properties:
      city: {type: string}
    required: [city]
    additionalProperties: false
required: [shipping]
additionalProperties: false
```

The required setting is `additionalProperties` with the value `false`, which becomes `False` when the schema is a Python dict.